A developer trading cost against intelligence on one Claude model should first check whether a newer version of that model exists. Where it does, testing the upgrade is the opening step; otherwise the starting point is an effort sweep, which tries different effort levels on the current model. Effort and model choice are two of the single-model tradeoff levers, alongside an elapsed-time clock, budgets and caps, and re-running failures at a higher setting.